**Timeline: Review Board Commitments Across a Trial**

The Statement of Compliance text in Anthropic's clinical-trial-protocol skill (anthropics/healthcare repository, protocol foundation step) consists of general guidance and two template statements, of which Claude selects one. Its commitments can be arranged by when they apply.

**Standing requirement.** According to the guidance, every engaged institution must hold a current Federal-Wide Assurance (FWA), which the Office for Human Research Protections (OHRP) issues.

**Submission.** Each institution must provide the protocol, the associated informed consent documents and recruitment materials to an appropriate Institutional Review Board (IRB) or Ethics Committee (EC) registered with OHRP, for review and approval. Both templates say that the protocol, informed consent form(s), recruitment materials and all participant materials will go to the IRB.

**Before the first enrollment.** Under either template, no participant is enrolled until both the protocol and the consent form have been approved.

**When the protocol is amended.** Both templates require the IRB to review and approve an amendment before the changes are put into effect. The second template adds a promise by the Principal Investigator: no deviation or change will occur without prior agreement from the funding agency and from the Investigational New Drug (IND) or Investigational Device Exemption (IDE) sponsor, plus documented IRB approval.

**When participants face an immediate hazard.** The second template exempts from that promise a deviation or change that is necessary to eliminate an immediate hazard to trial participants.

**When the consent form changes.** In both templates, all consent form changes are IRB-approved. A determination is also made on whether participants who consented with a previously approved form must give new consent.